**The group endpoints of the Compliance API**

`GET /v1/compliance/groups`, List Compliance Groups in the Claude Compliance API, returns a paginated list of role-based access control (RBAC) groups and groups provisioned through SCIM (System for Cross-domain Identity Management). Get Compliance Group returns one group by ID. `GET /v1/compliance/groups/{group_id}/members` returns one group's members. The two list endpoints accept the same `limit` and `page` parameters as the organization users endpoint.

```bash
curl --fail-with-body -sS -G \
  "https://api.anthropic.com/v1/compliance/groups" \
  -H "x-api-key: $ANTHROPIC_COMPLIANCE_ACCESS_KEY" \
  -H "anthropic-version: 2026-10-21"
```